# Review of a team's draft notes on iOS testing in Claude Code Desktop

These comments correct a draft checklist for testing an iPhone app from Projects with the iOS Simulator pane (public beta, macOS). Projects testing needs Claude Desktop v19.28495.0 or later and, on Team and Enterprise plans, Remote Control on for the organization.

**Draft: "Turn on Remote Control and you're set up."**
Incomplete. In **Settings > Code**, set the Remote Control dropdown to **Continue and start new sessions** or **Only start new sessions**. Also add the app's folder to the **Folders** list there, which lets Claude edit files and run commands in it.

**Draft: "In the project, ask Claude to run the app."**
Say where the project is, and name Remote Control. Select **Projects** in the **Code** tab's sidebar, open or create a project, and write something like:

```text
Using Remote Control on my Mac, build the app and run it in the simulator to check the onboarding flow.
```

Should Claude ask to work in the app's folder, allow it.

**Draft: "Watch the test in the project conversation."**
The test runs in a thread, a separate session. Click it when it appears, and choose **iOS Simulator** from the **⋯** menu in its header if the pane is missing.

**Draft: "Cmd+H goes Home."**
Home is **Cmd+Shift+H**, as in Apple's Simulator app. **Cmd+L** locks, **Cmd+Up Arrow** and **Cmd+Down Arrow** change volume, and **Cmd+Right Arrow** or the rotate button turns the device a quarter turn clockwise.

**Draft: "Select a disabled iOS service and continue."**
Open **Device > iOS services**, or click **Some services off** if shown, and select the service; **Turn all on** in **Device > iOS services** covers that whole simulator. A service marked **On at next start** needs a simulator restart first.